**Q: I want to run `/claude-api hillclimb` on my support bot, which is built on Claude. What do I need to have ready first?**

You need a runnable eval script. That means a program you can start from the command line, which exercises your app against a fixed set of prompts and prints a score.

Hill-climbing is a loop: run the eval, read the failures, change something in the codebase, run again, and repeat until the score stops moving or the budget runs out. The `/claude-api hillclimb` flow treats the script as a hard prerequisite, so it begins by asking whether you have one. Be ready to give the exact command and the location where it writes its per-case results.